Matching a shell command to its output in a Claude API code execution response comes down to one ID. The command arrives first, in a `server_tool_use` block whose `name` is `bash_code_execution` and whose `input.command` holds the text Claude ran. The block after it repeats that call's `id` as `tool_use_id` and wraps `stdout`, `stderr`, `return_code`, and a `content` list in an object typed `bash_code_execution_result`. In the Python SDK, the block type to look for is `bash_code_execution_tool_result`:

```python
for item in response.content:
    if item.type == "bash_code_execution_tool_result":
        if item.content.type == "bash_code_execution_result":
            print(item.content.stdout)
```